`output-300k-2026-03-24` is a beta header that allows up to 300k output tokens on the Message Batches API. It is supported on Claude Opus 5.5, Claude Opus 5, Claude Sonnet 5.5, Claude Sonnet 5, Claude Haiku 5.5, Claude Opus 4.8, Claude Opus 4.7, Claude Opus 4.6, and Claude Sonnet 4.6. Claude Mythos 5.1, whose synchronous Messages API limit is 128K tokens, does not appear in that list.